**I assumed LinkedIn Ads Skills by PaidSync.ai needs a live hookup to my ad account before it can do anything. Is that right? And would it edit my campaigns on its own?**

A live connection is only one of two options. The skills in LinkedIn Ads Skills by PaidSync.ai, a plugin in the Claude marketplace, can work from files you export out of LinkedIn Campaign Manager. Alternatively, they can work live through the PaidSync connector that comes bundled with the plugin. On your second question, the listing states that "the skills ask for your approval before any change." By that description, a change to the account waits for you to approve it.